# How to change the hosts of a Claude Tag Bundle Domain

This procedure uses the Claude API's beta Update Bundle Domain endpoint to edit which hosts a Bundle Domain covers. A Bundle Domain is a network rule attached to a Claude Tag Bundle.

**1. Collect the two identifiers.** Put the Bundle's identifier, which starts with `capp_`, in `BUNDLE_ID`. Put the Bundle Domain's identifier, which starts with `apr_`, in `DOMAIN_ID`. They fill the `bundle_id` and `domain_id` path parameters of `POST /v1/organizations/claude_tag/bundles/{bundle_id}/domains/{domain_id}`.

**2. Write out every host you want.** The `match.hosts` field is sent as the whole list, so include the hosts you are keeping along with the new ones. The other fields of `match` (`methods`, `path_patterns`, and `ports`) are whole lists too.

**3. Check the wildcards.** Each entry is either a hostname or `*.` followed by a domain. The entry `*.example.com` does not include `example.com`, so a rule meant for both needs both entries.

**4. Send the request.**

```bash
curl https://api.anthropic.com/v1/organizations/claude_tag/bundles/$BUNDLE_ID/domains/$DOMAIN_ID \
    -H 'Content-Type: application/json' \
    -H 'anthropic-version: 2026-10-21' \
    -H 'anthropic-beta: experimental-claude-tag-2026-10-21' \
    -H "Authorization: Bearer $ANTHROPIC_API_KEY" \
    -d '{
          "match": {
            "hosts": [
              "example.com",
              "*.example.com"
            ]
          }
        }'
```

Since this body names only `hosts`, the rule's action, methods, path patterns and ports stay as they were. The rule also keeps its `apr_` identifier, so you can use the same `DOMAIN_ID` for the next edit.